Memory is ruled out as a way of choosing whom to remind about an unpaid invoice. A customer has to show up in an AR (accounts-receivable) report before Claude may write that customer a reminder, and anyone absent from such a report gets none. This restriction on recipients belongs to invoice-chase, one of the skills in Anthropic's Small Business plugin.